**Which Compliance API entries show on/off changes to PDF, Google, research and computer use settings?**

A user's change to the multimodal PDFs, Google Drive, Google Drive search, Gmail integration, Google Calendar integration, research mode or computer use setting is described by a before-and-after pair: `previous_value` and `current_value`, both optional and boolean or null. In Anthropic's Compliance API feed (`GET /v1/compliance/activities`), these pairs sit in the `updates` array of `claude_user_settings_updated` under the types `multimodal_pdfs_enabled`, `gdrive_enabled`, `google_drive_search_enabled`, `gmail_integration_enabled`, `google_calendar_integration_enabled`, `research_mode_enabled` and `computer_use_enabled`, in that order. The set of recorded settings includes just the Google Calendar one from this group, though older events may list additional settings.